Priya manages a small mobile team at a grocery delivery company. She spends much of her day in Claude drafting release notes and answering questions from support, and she keeps wishing she could look at the actual app from the same conversation instead of asking a developer to pull out a phone.

Revyl is a plugin in the Claude marketplace on claude.com that addresses this. Its listing describes two things a user can do from Claude: browse Revyl Atlas, which Revyl calls a team's shared record of how its app behaves, and run live iOS and Android cloud devices.

Both platforms are covered, so Priya's iPhone and Android versions are each within reach. She finds the plugin at https://claude.com/marketplace/plugins/revyl and selects "Add to Claude," then signs in with her Revyl account and chooses the organization to connect.